**`data` and `next_page`: the List Skill Versions response**

`data` and `next_page` are the two top-level fields returned by List Skill Versions, a beta endpoint of the Claude API at `GET /v1/skills/{skill_id}/versions`. `data` is an array of `BetaSkillVersion` objects, which are the results on the current page. `next_page` is either a string token for fetching the following page or `null` when nothing further is available.